**Can the inputs of a click or a keystroke be redefined?**

They can't. Adding an extra field to Claude's click action, or renaming the field that carries typed text, would mean editing the input schema, and for desktop control on Claude Platform that schema lives inside Claude's model, where it is fixed. The same fact saves work, because your request has no schema to supply for these actions, unlike a custom tool definition. A tool of this kind is called schema-less, and the computer use tool (`computer_toolset_20260801`) is one. Your application's job is to run the calls in the shape that Claude sends them.